**Recently blocked, the review tab in `/permissions`**

Recently blocked is the name that Claude Code 2.1.314 gave to the review tab of the `/permissions` command. In the same release the tab became stricter about approvals: it refuses to approve a call that the user can't read in full. This includes a call that the terminal is too short to show. The tab's footer also says what Esc will do with marked rows.

```
/permissions
```